**An `msauth` URI shown under iOS / macOS**

Seeing an `msauth` URI appear in a separate **iOS / macOS** section of an Entra app registration, after entering it under **Mobile and desktop applications**, is not a mistake. Microsoft Entra may display it there, and that placement is normal. The URI is one of the broker redirect URIs that enable brokered sign-in on managed devices, with one added per operating system in the deployment. They are part of registering the app for the local Microsoft 365 connector in Claude Desktop on 3P.